**`GITHUB_TOKEN`, commit pins and GitHub skill URLs**

`GITHUB_TOKEN` is what you set when `ant apply` (`ant` CLI 1.30.0 or later) has to fetch a skill from a private repository. For any skill given as a GitHub URL, such as a directory in Anthropic's open-source `anthropics/skills` repository, the command downloads that directory and uploads it as the Claude API skill. It pins the skill to the commit the URL resolved to, and the pin holds across later runs until one of them uses `--upgrade`.